Key points, decisions with their rationale, and TODOs are the kinds of material worth keeping after an important conversation or work session with Claude. To summarize, preserve, or extract them as short outcomes that are ready for retrieval from XMemo, the XMemo memory plugin in the Claude marketplace provides a skill called `distill-session`.